**Q: After I've told Claude which theme I want, what does the theme-factory skill instruct it to do with my slides?**

Anthropic's theme-factory skill, part of the anthropics/skills repository, sets out four instructions for the stage after a theme is selected. Claude is to read the corresponding theme file from the `themes/` directory, which holds each theme's complete specification. It is then to apply the colors and fonts specified there consistently throughout the deck. The third instruction is to ensure proper contrast and readability, and the fourth is to maintain the theme's visual identity across all slides. If you chose Golden Hour, for example, Claude would read that theme's file and use its palette and fonts across the whole deck.